**Delete Code Artifact (Claude Compliance API)**

Delete Code Artifact permanently deletes a Code Artifact together with all its versions. The Claude Compliance API describes it as a destructive operation that cannot be undone.

```
DELETE /v1/compliance/apps/code/artifacts/{artifact_id}
```

A 200 response does not mean the content is already gone. It means the deletion is initiated and the Artifact is claimed, and content removal completes asynchronously.